**When does a new Claude product need to go past our risk person, and when can IT just handle it?**

Ask "Does it move risk?", which is one of the three questions to re-run for every new Claude product in a Claude Enterprise deployment. The test is whether the product gives Claude a new kind of reach. That can take three forms:

- reach into a new class of data
- a new degree of autonomy
- being placed in front of new people

If any of these applies, your organization's risk owner should be consulted. For instance, with Claude Tag, the Slack surface in beta on the Team and Enterprise plans, a channel with a guest present would put people outside the organization in front of Claude's channel-scoped access. That is new reach, so the decision goes to the risk owner.